A Safety Case file is a copy of a Safety Case that Anthropic can write to a bucket in your own cloud account. These files give a team a second way to read the cases Anthropic sends and to respond to them, alongside the Safety Cases API, which is in beta as part of the Compliance API. Field names in the files come from the API, so `status`, `transcripts` and `updated_at` look familiar. The two formats aren't identical, though: a file has `schema_version`, for example, and has no `organization_id`.